Your system may already have a stable ID for each end customer, such as `cust-8f2a1c`, and you can record it on the customer's Claude API user profile. Uniqueness isn't required of that value. You can also record the customer's country, taking care not to enter your own. These values belong in `reference_id` and `country`, which appear under `external_user_details` as in this excerpt of a created profile:

```json
{
  "external_user_details": {
    "reference_id": "cust-8f2a1c",
    "country": "US"
  }
}
```